An Owner (an Owner or the Primary Owner) is the person you ask to revoke a certificate authority (CA) for an MCP tunnel in Claude Enterprise. Before making that request, print the CA fingerprint on every install of the tunnel stack, so that you know which CA each one depends on. The check matters because revocation has an immediate effect: any install still using the revoked CA fails its requests, and it keeps failing until an Owner adds that CA again or you replace it.